**Incident review: two failed credential requests in one provisioning run**

**Background.** A provisioning script adds credentials to Bundles through the Claude Tag API, which is in beta for Claude Enterprise organizations and requires `anthropic-beta: experimental-claude-tag-2026-10-21`. One run stopped twice, and the team mishandled both stops.

**First failure.** A request to add a credential returned `503` with the code `create_outcome_unknown`:

```text
the credential may or may not have been stored; send the request again, which adds no duplicate
```

The script treated the credential as missing and halted, and an engineer held off on a retry for fear of creating a second copy. Both reactions were mistaken. The code says only that the API couldn't confirm the addition, and the remedy is to resend. If the first request did store the credential, the resend can return `409` with `credential_already_exists`. After a resend, the credential that this error names is usually the one that the first request added.

**Second failure.** A later request returned `400` with `credential_limit_exceeded` and the message "the bundle holds as many credentials as it can". The engineer resent it, copying the earlier fix, and got the same error. The Bundle was at its credential limit. The available remedies were to delete a credential first or to put the new one in another Bundle, and the team chose another Bundle.

**Support contact.** The first message to support described the failures without identifying them. It should have quoted the `request_id` found in each response body.

**Actions.**

1. Resend on `create_outcome_unknown`.
2. Stop and alert on `credential_limit_exceeded`.
3. Log `request_id` for every failed response.